**Read-only access to Claude apps gateway spend limits**

Reporting tools often need to see spend caps without the ability to change them. On a Claude apps gateway, such a tool can be allowed to list the caps, look one up by its ID, and read the `/effective` and `/audit` endpoints, since read-only access spans all the admin `GET` endpoints. To grant it, add an `{id, key}` entry to `read_keys`, an optional array under `admin` in `gateway.yaml`.

```yaml
admin:
  write_keys:
    - { id: terraform, key: "${GATEWAY_ADMIN_WRITE_KEY_TF}" }
  read_keys:
    - { id: reporting, key: "${GATEWAY_ADMIN_READ_KEY}" }
```